**Pair-programming transcript: tidying up a paused turn**

Two developers are editing a manual Claude API loop that uses web search, a server-side tool. The last run ended with `stop_reason: "pause_turn"`, which means the server stopped partway through the turn.

**Ines:** The last message is from the assistant. Shouldn't I add a user line, "Continue.", so it has something to answer?

**Tomas:** No extra user message. The paused response ends in a `server_tool_use` block. The API sees that block at the tail and resumes without being told.

**Ines:** Then I'll append the response, minus the blocks I don't display.

**Tomas:** Append it unchanged, as a new assistant message, and send the request again. The server continues from where it left off.

```python
messages.append({"role": "assistant", "content": response.content})
```

**Ines:** If it pauses three times, can the newest response replace the older ones?

**Tomas:** Keep all three. The second might begin with the result of a tool call that the first one issued. Remove the first, and the API answers with a 400 because that call is missing.

**Ines:** Where does this handling go? I have a branch for `tool_use` and one for the final answer.

**Tomas:** A dedicated resume block goes immediately after each request, before either branch. But scroll down: your `while` loop already has a `pause_turn` case that appends the response and resends.

**Ines:** So the separate block is redundant here.

**Tomas:** Yes. What your case lacks is a limit. Count the resumes and give up after a fixed number, or a turn that keeps pausing will never leave the loop.